`span.outcome_evaluation_end` in Claude Managed Agents (beta) reports that one cycle of evaluating an outcome, a goal defined for the agent to work toward, has completed. Its result decides what comes next:

```text
needs_revision          another cycle follows
satisfied               terminal
max_iterations_reached  terminal
failed                  terminal
interrupted             terminal
```

Of the five results, `needs_revision` is the single one that is not terminal, so the event alone does not prove that evaluation is over.